`data` and `last_id` are two attributes of the page object that a `list()` call returns in the Anthropic Python SDK. `first_page.data` holds the items of the current page and nothing beyond it. `first_page.last_id` is the cursor for pagination. Because `data` is limited to one page, a program that needs all items iterates the `list()` result itself, which auto-paginates.

```python
client = anthropic.Anthropic()

first_page = client.messages.batches.list(limit=20)  # Claude Message Batches
for batch in first_page.data:   # this page only
    print(batch.id)
print(first_page.last_id)       # cursor
```